**Adding the Claude Code Base Action to a workflow**

The Claude Code Base Action, which runs Claude Code in GitHub Actions, is added to a workflow step with `uses: anthropics/claude-code-base-action@beta`. The prompt goes under `with:` in one of two forms. The `prompt` input holds the text directly, and the `prompt_file` input holds the path to a file that contains it. This step uses a direct prompt:

```yaml
- name: Run Claude Code with direct prompt
  uses: anthropics/claude-code-base-action@beta
  with:
    prompt: "Your prompt here"
    claude_args: '--allowedTools "Bash(git:*),Read,Glob,Grep"'
    anthropic_api_key: ${{ secrets.ANTHROPIC_API_KEY }}
```